`traces.max_content_bytes`, the per-span byte limit in the Anthropic Terraform provider's `anthropic_beta_telemetry_destination` data source, applies to "content" in a defined sense. Content means model prompts and responses, and tool inputs and outputs. These four kinds of material are what the API shortens when a span bound for the OpenTelemetry destination carries more bytes of content than the limit allows.